A freelance web developer is adding shared browsing to a client's tutoring site. The sample code has placeholders for a key and a secret, and he can't tell where in the client's Zoom account those values live.

The Zoom plugin's get-started guide for the Zoom Cobrowse SDK, in Anthropic's knowledge-work-plugins repository, makes this its first step, getting SDK credentials:

1. In Zoom Workplace, go to **Advanced** → **Zoom CPaaS** → **Manage**.
2. Click **Build App**.
3. Locate **SDK Key** and **SDK Secret**.

He needs both values for the later steps. In the guide's example, the SDK Key appears as `app_key` in the JWT (JSON Web Token) payload and as `sdkKey` in the customer page. The SDK Secret signs the JWT on the token server, because tokens are generated server-side to protect it.